A framework or gateway that tailors requests to each model ID must know `claude-opus-5-6` before it can be trusted with Claude Opus 5.6 traffic. A release that doesn't recognize the ID might reject it outright. It might also pass along settings that Claude Opus 5.6 rejects. Confirm that the release in use recognizes the new ID as part of the migration.